A creator who wants to check newsletter performance, write and schedule emails, organize subscribers and tags, or build sequences without leaving Claude can do so through a listing in the Claude marketplace. That listing is the Kit MCP, which belongs to Kit, an email marketing service aimed at creators. The marketplace page offers an "Add to Claude" link for it.